Audience, issuer and keys are the three values to check when sign-in to Claude Desktop on third-party (3P) succeeds but the LLM gateway refuses requests. Compare what the gateway validates for each of them against the token that it receives. If the gateway is LiteLLM, there is one more possible cause: LiteLLM rejects a user who has no LiteLLM user record.